**How to rename or delete one conversation in the Claude app**

Each conversation in the Claude app has a name, which is displayed at the top of the screen while the conversation is open. That name is also a control. Clicking it brings up two options for the open conversation, "Delete" and "Rename", so both tasks begin with the same steps.

To give a conversation a different name:

1. Navigate to the conversation you want to rename.
2. Click the conversation's name at the top of the screen.
3. Select "Rename" from the options that appear.

To remove a single conversation:

1. Navigate to the conversation you want to delete.
2. Click the conversation's name at the top of the screen.
3. Select "Delete" from the options that appear.

The two procedures differ only at step 3. In both cases you open the conversation first, because the name at the top of the screen belongs to the conversation you are viewing.

These steps handle conversations one at a time. The Claude app offers a third action as well, bulk deletion, which removes several conversations in one go and is carried out from the Recents list instead of from inside an open conversation.